`autoUpdatesChannel` is a Claude Code setting in the updates and versioning group. It lets Claude Code follow the stable release channel instead of latest. The key can go in any settings file: `~/.claude/settings.json` for the user, `.claude/settings.json` for the project, `.claude/settings.local.json` for local settings, or managed settings deployed by an organization.